**Why an MCP Inspector CLI write fails with `--config`**

An attempt to add, change or delete a server in a file passed with `--config` is rejected by the MCP Inspector CLI. Writes are limited to the writable catalog, meaning the one given by `--catalog`, the one named in `MCP_CATALOG_PATH`, or the default. The limit covers all three catalog-writing methods: `servers/add`, `servers/edit` and `servers/remove`. This edit points at a catalog and is therefore aimed at a writable file:

```bash
mcp-inspector --cli --catalog ~/.mcp-inspector/mcp.json --method servers/edit --server my-server --rename my-renamed-server
```